**Am I right that the Sprinto plugin for Claude can only search policies and can't add or approve them?**

No, it does more than search. The Sprinto plugin's listing in the Claude marketplace says it helps authorized organization users both search policies and manage them, and its tool list includes four policy actions. `action__ADD_POLICY` is named for adding a policy and `action__ADD_POLICY_EXCEPTION` for adding an exception to one. Approval has its own tool, `action__APPROVE_POLICY_V2`. The fourth, `action__ASSIGN_POLICY_ACK_TO_EMPLOYEES`, is named for assigning a policy acknowledgment to employees. Anthropic notes on the listing that it does not control which tools developers make available and cannot verify that they won't change.